A bridge club's scorekeeper tinkers in Python and wants Claude to total two rounds of points with real arithmetic code. He expects to write a separate description of the inputs and has been putting it off.

No separate description is needed with the beta tool runner in Anthropic's Python SDK, which runs a function whenever Claude calls it. The smallest useful tool looks like this:

```python
from anthropic import beta_tool

@beta_tool
def calculate_sum(a: int, b: int) -> str:
    """Add two numbers together.

    Args:
        a: First number
        b: Second number
    """
    return str(a + b)
```

`@beta_tool` reads the function's arguments and its docstring, including the `Args:` lines, and derives the JSON schema from them. The `str()` call matters too: structured values such as numbers have to be encoded as strings before a tool returns them. The function then goes in the `tools` list of `client.beta.messages.tool_runner(...)`.